Two IDs are enough to remove a service credential from a Claude Tag Bundle in Python: the credential's, which starts with `apc_`, and the Bundle's, which starts with `capp_`. The first goes in as a positional argument and the second as `bundle_id`:

```python
import anthropic

client = anthropic.Anthropic()

deleted = client.beta.organization.claude_tag.bundles.credentials.delete(
    "apc_01SvpyRQK3nN6eH9uhRA7n1q",
    bundle_id="capp_011CZkZjLP1cWxj5EtMmdgbq",
)

print(deleted.bundle_credential_id)
```

The last line prints the ID of the credential that was removed. This is the `delete` method of the Claude Tag API, a beta for Claude Enterprise organizations only. The removal is permanent, and a read-only credential must be deleted in claude.ai instead.